# Following the identifiers through a Managed Agents integration

A Claude Managed Agents program in TypeScript can be read as a chain of IDs, each produced by one `client.beta` call and consumed somewhere later.

**The environment ID.** `client.beta.environments.create` takes a `name` and a `config`, for example `name: "my-dev-env"` with `config: { type: "cloud", networking: { type: "limited", allow_package_managers: true, allow_mcp_servers: true } }`. That config describes a cloud environment with limited networking in which package managers and MCP servers are allowed. The result's `id` has the form `env_...` and travels to the session's `environment_id` field.

**The agent ID.** `client.beta.agents.create` returns the agent. This ID is long-lived: agents persist, are reusable and carry versions, so the application stores the ID once and supplies it to every later session rather than making a fresh agent per request. No session can be created until this ID exists. A session accepts it in either of two shapes:

```typescript
// short form
await client.beta.sessions.create({
  agent: agent.id,
  environment_id: environment.id,
});

// object form, naming the version
await client.beta.sessions.create({
  agent: { type: "agent", id: agent.id, version: agent.version },
  environment_id: environment.id,
});
```

**The session ID.** `client.beta.sessions.create` returns an object with `id` and `status`. The `id` completes the address of the session's trace:

```typescript
console.log(`Trace: https://platform.claude.com/workspaces/default/agents/sessions/${session.id}`);
```

**The workspace ID.** The `default` segment of that URL is correct only for an API key in the Default workspace. For a key in any other workspace, that workspace's ID takes its place.